**When a conversation no longer fits the context window**

A session that runs for many turns, such as a chat in which large files are pasted in one after another, can grow past what the model's context window holds. Carrying on requires replacing the older turns with a shorter summary. On the Claude API, developers can have that summary written for them by the feature called compaction. The writing is not instant, so it is a latency cost to plan for.